Before her Claude agent can process race results for a running club's website, a developer wants to describe the place where it will work, and she wants that place in the cloud. Her first attempt puts `"type": "cloud"` at the top level of the JSON.

Claude Managed Agents (beta, `anthropic-beta: managed-agents-2026-04-01`) calls this an environment, created with `POST https://api.anthropic.com/v1/environments`. The body has a `name` and a `config` object, and the settings are nested inside `config`. A cloud environment sets `config.type` to `"cloud"` and describes its network access in `config.networking`:

```json
{
  "name": "race-results-env",
  "config": {
    "type": "cloud",
    "networking": { "type": "limited", "allow_package_managers": true, "allow_mcp_servers": true }
  }
}
```

Note the two `type` keys: the outer one, in `config`, gives the kind of environment, while the inner one, in `networking`, gives the kind of network access. Sessions refer to the environment through `environment_id`.